**Decision guide: does the Sequenzy plugin fit an email task in Claude?**

*Is the email marketing run on Sequenzy?* The Sequenzy plugin in the Claude marketplace is described as a way to run Sequenzy email marketing from Claude, so the first check is whether Sequenzy is the service in use.

*Does the task concern the audience?* Subscribers, meaning the people who receive the mail, and segments, meaning groups drawn from those people, are both among the areas that the plugin's listing names.

*Does it concern the messages?* Four of the listed areas apply here. Campaigns are marketing sends to an audience, and sequences are ordered series of emails. Templates are layouts kept for reuse. Transactional email, in common usage, is a message triggered by something an individual recipient did.

*Does it concern results?* Delivery stats, the numbers on how sent email was delivered, complete the seven areas that the Sequenzy plugin covers.

*Who stands behind the plugin?* The marketplace entry reads "Made by Sequenzy," so the plugin comes from the maker whose email marketing it runs. The same entry is marked "Anthropic verified." It can be found at claude.com/marketplace/plugins/sequenzy.